A company that wants its customers' Claude safety data kept in a bucket held by itself or by the customer should check model support first. The capability, Enterprise Frontier Safeguards (EFS) for customer traffic, has beta status and covers select models. On the Claude API, supported Messages API models include Claude Fable 5.2, Claude Opus 5.6, Claude Sonnet 5.6, and Claude Haiku 5.5. The supported list isn't the same on every platform.